The `handle_item()` method covers the work for exactly one claimed item on a self-hosted Claude Managed Agents worker (beta). Once called, it downloads skills, runs tool calls, posts the results back, and returns. That spelling is Python's; TypeScript names the method `handleItem()` and Go names it `HandleItem()`. In Python it is reached through a worker object, with `work` being an item already claimed from the queue:

```python
await client.beta.environments.work.worker(workdir="/workspace").handle_item(
    work_id=work.id,
    environment_id=environment_id,
    session_id=work.data.id,
    environment_key=environment_key,
    work_secret=work.secret,
)
```